Gabriel was annoyed by a kind of finding that Claude kept raising on his team's pull requests. On his feature branch he edited the file that holds the review instructions, pushed, and asked for another review. The feedback ignored his edit.

His team uses Code Review, in which Claude reviews GitHub pull requests for organizations on Team and Enterprise plans. `REVIEW.md` is a file in the repository that tunes what gets flagged. Code Review follows `REVIEW.md` from the base or default branch, and never from the pull request's own changes. A pull request therefore can't rewrite that file's rules for its own review.

For his new instructions to take effect, Gabriel needs the edited `REVIEW.md` to land on the base or default branch first, for example through a separate pull request that changes that file.